A tokenizer, which turns text into tokens, determines the result of token counting on the Claude API, and Claude models do not all share one. Claude 4.7 and later models, along with Claude Mythos Preview, use a newer tokenizer that produces approximately 30 percent more tokens from the same input text than earlier models do. The precise increase varies with content and workload shape, so prompts should be counted again on the model that will run them.